**If your identity provider rejects `offline_access`**

An identity provider can refuse the `offline_access` scope on the client that Claude Desktop on 3P uses for Workforce Identity sign-in to Google Cloud's Agent Platform; a PingFederate public client without the Refresh Token grant type is one example. The app has a workaround for that case alone. It comes with repeated prompts: lacking a refresh token, users must sign in again whenever the ID token expires, typically about once an hour. To apply it, set `omitOfflineAccess` to `true` inside `inferenceVertexWorkforceOidc`.